Elena, who leads a small data team, deployed Claude Gateway and tried to finish the sign-in setup from her laptop at a café. The service could not be reached, and she wonders if she should simply expose it to the internet.

In the Claude Gateway Terraform (Cloud Run) example from the anthropics/claude-code repository, the `ingress` input defaults to internal-only, so the service has no public URL. Opening it up would not help, because Claude Code's `/login` only accepts gateway hosts on private addresses, and public ingress therefore cannot serve clients.

The two-pass OAuth bootstrap must be completed from inside the VPC or from a corporate network connected through Private Service Connect (PSC). For a greenfield trial without that plumbing, the example suggests a browser proxied through an in-VPC VM, such as an SSH SOCKS tunnel over IAP. Elena keeps the default and finishes the bootstrap that way.